`GET /events` is the outbound route of a two-way Claude Code channel webhook server written in TypeScript for Bun. It returns a Server-Sent Events (SSE) stream, and each reply that Claude sends through the channel's `reply` tool is written to every connected listener. The response carries these headers:

```ts
return new Response(stream, {
  headers: { 'Content-Type': 'text/event-stream', 'Cache-Control': 'no-cache' },
})
```

Running `curl -N localhost:8788/events` shows the replies live. This route serves local testing; a real chat bridge would POST each reply to its chat platform instead. Channels are in research preview and need explicit enablement in Team and Enterprise organizations.